Changing an Amazon price, editing an Amazon listing, fulfilling an order or ending a discount are actions that go beyond reporting, and one Claude marketplace plugin says it can perform them from Claude. Its listing also names creating discounts, managing collections and tags, updating WooCommerce, and updating products and inventory in Shopify. That plugin is Windsor.ai for E-commerce.